A contractor maintains a small integration that reads a client's security results from the Claude Compliance API. He wants his code to keep working if a status string that he has never seen turns up one day.

The field in question is `comments_status`, part of the `SecurityPostureRetrieveResponse` that `GET /v1/compliance/organizations/{organization_id}/security_posture` returns. It says whether attestation comments were read. Its values include `"available"`, `"not_enabled"` and `"not_permitted"`, and the documented list has two more besides those.

The set is open, because more values can be added. The rule for that case is to read an unknown value as `unavailable`. In practice, the contractor writes a branch for each value that he recognizes and adds a default branch that treats anything else as `unavailable`, so that a new string does not cause an error or get mistaken for `"available"`.